`scan` is an optional object on the `claude_plugin_security_scan_override_updated` activity returned by the Claude Compliance API (`GET /v1/compliance/activities`). That activity records an administrator allowing a plugin version despite its security scan, or the allowance being revoked. The object is a snapshot of the security scan in effect for the version at that moment. It is null in two situations: the version had no scan, or the scan's result could not be read.